**One total or a full breakdown of token usage**

To get a single token total for a whole date range, leave out both `group_by[]` and `time_bucket_width`:

```
GET /v1/organizations/analytics/usage?starting_at=2026-03-01T00:00:00Z
```

For a breakdown, add dimensions with `group_by[]`, and optionally time buckets with `time_bucket_width`. Each combination that saw usage then gets its own row, sorted by the `order_by` metric or by time bucket, and paging through the results reaches all combinations, not only the top few. This is how Get Token Usage By Dimension, a beta endpoint of the Claude API, shapes its response.